`OptionExt` is the import that makes `.or_unset()` and `.or_null()` available in Anthropic's beta Rust SDK for the Claude API. Call one of them on an `Option` before passing it to the setter of a nullable field, meaning a field that accepts `null`.

```rust
use anthropic::OptionExt;
```

The two differ in how they treat `None`. With `.or_unset()` the field is left out of the request. With `.or_null()` the request sends `null`, and that often clears a stored value.